After moving his Claude calls into parallel threads, Kenji saw his accuracy collapse. He was appending answers as they finished, so prediction number three was being compared with the wrong ticket's label. The Claude Cookbook guide "Classification with Claude" (May 19, 2024) shows a Python pattern that keeps the order intact. Each submitted call returns a future, an object standing for a pending result, and a dictionary maps it to the position of its input. As futures complete, each result is written into a pre-sized list at that original position.

```python
import concurrent.futures

results = [None] * len(X)
with concurrent.futures.ThreadPoolExecutor(max_workers=batch_size) as executor:
    future_to_index = {executor.submit(classifier, x): i for i, x in enumerate(X)}
    for future in concurrent.futures.as_completed(future_to_index):
        index = future_to_index[future]
        results[index] = future.result()
```

`X` is the list of ticket texts, `classifier` labels one text, and `batch_size` limits how many calls run concurrently.